# Bug report: the billing settings page shows "Link your Claude account"

**Component:** billing settings, Claude Platform OAuth (beta)

**Observed.** The button that begins Linked billing approval reads "Link your Claude account". Its markup, with the logo left out, is:

```html
<a class="claude-button" href="/claude/billing/link">
  <!-- Claude logo <svg> -->
  Link your Claude account
</a>
```

**Expected.** The label should be "Link your Claude organization", the phrase that Anthropic gives for the Linked billing button.

**Cause.** The author saw three phrases that start with "Link your Claude" and treated them as interchangeable. Two of them, "Link your Claude account" and "Link your Claude identity", are in the list for the sign-in button and are not given for Linked billing. The reverse also holds: the six sign-in phrases do not include "Link your Claude organization".

**What is already right.** The `href` needs no change. `/claude/billing/link` is the value in Anthropic's sample, where it represents the back-end route, owned by the developer, that starts the Linked billing approval. Our server uses that same path. The class and the logo are also correct, because the sign-in button and the Linked billing button have one design. Going from Anthropic's sign-in sample to its billing sample takes two edits: `/auth/claude` becomes `/claude/billing/link`, and "Sign in with Claude" becomes "Link your Claude organization". The author made the first edit and chose the wrong words for the second.

**Fix.**

```html
<a class="claude-button" href="/claude/billing/link">
  <!-- Claude logo <svg> -->
  Link your Claude organization
</a>
```

**Follow-up.** The reviewer should compare the page with the Linked Billing Beta Terms (https://www.anthropic.com/legal/linked-billing-terms), which govern how the Claude name and logo may be used on this button.